After a weekend spent making a Claude Code mod, an extension that registers hooks, a graduate student named Amara wants her lab mates to try it. She is unsure what to tell them to type, and her README has nothing yet on installing it.

The built-in `plugin-authoring` skill handles this since its improvement in Claude Code 2.1.290. With that skill, Claude now gives the one command another person runs to install a mod the user made. Claude also writes that command in a README's install section. Amara works on her mod with the `plugin-authoring` skill, copies the single command Claude gives her into a message to the lab, and anyone who opens the README later finds the same command in its install section.